Nothing moves on screen just because Claude asked for a click. The request arrives as data in a Messages API response, and code written by the developer must carry it out, using the arguments in the block's `input`, inside an environment the developer controls (a virtual machine or container). Results go back to Claude in the next API call. This division of work is how the computer use tool, declared as `computer_toolset_20260801`, operates.